**Transport choices for OpenTelemetry export in Claude Desktop on 3P**

The OpenTelemetry exporters in a third-party (3P) Claude Desktop deployment use `http/protobuf` unless told otherwise, with `http/json` and `grpc` as the alternatives. Under `grpc`, HTTP traffic to the same endpoint continues for certain exports, the app's own events among them. The transport is picked with the enum key `otlpProtocol`, labeled "OTLP protocol" in the app and part of the managed configuration since version 1.2581.0.